**Model version** is the setting that determines the hosting option of a Claude deployment in Microsoft Foundry, either Hosted on Azure or Hosted on Anthropic. In the new Foundry portal, select **Deploy** and **Custom settings** on the model card, expand **Model version settings**, open the **Model version** dropdown, and pick the version labeled with the hosting option you want. Selecting **Default settings** skips this choice: for a model available in both hosting options, the deployment is automatically configured as Hosted on Azure.